`postmortem-conventions.md`, kept in the `memory-seed` folder of the "Ship Your First Managed Agent" workshop sample in the anthropics/cwc-workshops repository, fixes how times appear in a postmortem, the report written after an incident. Its rule reads: "Times are UTC, written HH:MM:SS." This sets two things, the time zone and the format. Every time is given in UTC, and it is written as hours, minutes and seconds separated by colons. The convention belongs to the workshop's fictional e-commerce on-call team.